**Q: I wrote my structured outputs code for the Anthropic Python SDK back in November 2025 and it sets `output_format`. Is that still where the format goes?**

That field comes from the earlier approach. The Anthropic Python SDK first added structured outputs as a beta in version 0.73.0, released on 2025-11-14, which matches when you wrote your code.

Version 0.77.0, released on 2026-01-29, added support for Structured Outputs in the Messages API. The same release migrated to sending the message format in `output_config` rather than `output_format`. From 0.77.0, `output_config` is what the Python SDK uses for structured outputs, so review any code written against the 0.73.0 beta when you upgrade past that version.